Zendesk MCP Bridge, the Claude plugin for Zendesk Support, operates through the Zendesk account and permissions that the user already has. Its marketplace listing places all of the plugin's ticket work under that condition: prioritizing assigned tickets, investigating conversations and history, drafting replies and internal notes for approval, making controlled updates, previewing bulk maintenance and summarizing live ticket data all happen using the person's existing Zendesk account and permissions.